# Worked example: one civil count from timeline to brief

Suppose counsel is working up a civil count with the `litigation-legal` plugin from Anthropic's claude-for-legal repository and runs `/claim-chart --civil`. The result is an element chart, which lines up each element of the cause of action against the evidence.

**Starting from the chronology.** Counsel already has output from `litigation-legal:chronology`. The `/claim-chart` skill treats these as two different things: the chronology is the timeline, while the element chart is the proof matrix. They still feed each other, since an entry in the chronology often ends up as the evidence cite in a chart cell.

**An element with no evidence.** For one element, the record holds nothing. Claude is told not to extrapolate. The cell is marked `gap` in this civil chart, and the skill's rule names `needs-evidence` or `gap` as the states for missing evidence, never a guess.

**A cell that waits on discovery.** Another cell is marked `needs-discovery`. Cells in that state often turn into deposition topics for `litigation-legal:deposition-prep`. Once the deposition is taken, the new testimony fills cells in the chart.

**Moving toward a brief.** Rows with evidence behind them are marked `supported`. The fact section of an MSJ (motion for summary judgment) brief is often built directly off those rows, which is the reason the skill links to `litigation-legal:brief-section-drafter`.

**Closing the run.** Claude ends with the next-steps decision tree defined under `## Outputs` in CLAUDE.md, adjusted to the chart just produced. The five default branches are draft the X, escalate, get more facts, watch and wait, and something else. They are a starting point and not a lock-in, and the lawyer picks.